**The empty patch in step 2 of the GKE `v1beta1` migration**

The empty patch, `--type=merge -p '{}'`, stores an Agent Sandbox object as `v1beta1`. Step 2 of the GKE migration for self-hosted Claude Managed Agents sandboxes applies it to every object of the four Agent Sandbox types in all namespaces. Repeat the loop until every line ends in `patched (no change)`, and fix any object whose patch is refused before going on. If another application uses Agent Sandbox on the cluster, migrate its objects first. Once GKE removes `v1alpha1`, an object still stored that way cannot be read or deleted, and listing its type across the cluster fails.

```sh
for type in sandboxes.agents.x-k8s.io sandboxclaims.extensions.agents.x-k8s.io sandboxtemplates.extensions.agents.x-k8s.io sandboxwarmpools.extensions.agents.x-k8s.io; do
  kubectl get "$type" -A -o jsonpath='{range .items[*]}{.metadata.namespace} {.metadata.name}{"\n"}{end}' |
    while read -r namespace name; do kubectl -n "$namespace" patch "$type" "$name" --type=merge -p '{}'; done
done
```